**Why does the initiating-coverage skill make Claude check for inputs before doing any work?**

The initiating-coverage skill, part of the equity-research plugin in Anthropic's financial-services GitHub repository, builds an equity research initiation report (a first-time coverage report on a company) in five tasks, and each task has strict prerequisites. Its instruction to Claude is direct: "Always verify inputs before starting a task." The skill gives three costs of skipping that check. A task run without its required inputs wastes time on incomplete work, produces low-quality outputs, and requires rework. Valuation analysis (Task 3), for example, depends on the financial model from Task 2, so the skill has Claude confirm that the model exists before valuation begins.